Recurring work can be completed by Claude while your computer sleeps and the desktop app is closed, since Claude Cowork executes scheduled tasks in the cloud. Such tasks run either automatically or on demand. You have two ways in: click "Scheduled" in the left sidebar, where tasks are viewed, created and managed, or enter this command in any Cowork task:

```
/schedule
```